**Q: I'm putting Claude Code on my Windows laptop, without WSL. Do I have to right-click and run the terminal as Administrator? And does it matter which terminal I open?**

Administrator rights aren't needed. You can install Claude Code on native Windows from either PowerShell or CMD, and the choice changes only which install command you run. Check the prompt to see where you are: PowerShell shows `PS C:\Users\YourName>`, while CMD shows `C:\Users\YourName>` with no `PS` in front.

In PowerShell, run:

```powershell
irm https://claude.ai/install.ps1 | iex
```

In CMD, run:

```batch
curl -fsSL https://claude.ai/install.cmd -o install.cmd && install.cmd && del install.cmd
```